The connector URL of a Claude Enterprise MCP tunnel, for example `https://docs.abc123.tunnel.anthropic.com/mcp`, combines a route name (`docs`), the tunnel domain (`abc123.tunnel.anthropic.com`) and the path of the private Model Context Protocol (MCP) server (`/mcp`). It looks like an ordinary web address, but Claude is the only sender that can make requests to a tunnel domain. A browser tab or a `curl` command is therefore not a way to test the tunnel. Run the test from Claude instead.